Self-hosted Claude Managed Agents is the exception to how Anthropic's legacy zero data retention (Legacy ZDR) treats Claude Managed Agents. In the general case, Claude Managed Agents is listed as not covered, because it is a stateful resource and its session transcripts stay in place until you delete them. When it is self-hosted, you are the party that stores the transcripts, and that is what sets it apart.